Cram mode is what the study-plan skill in Anthropic's claude-for-legal Law Student plugin uses when an exam is less than four weeks away. The skill tells Claude to flag the tradeoff to the student: the plan prioritizes high-yield topics over full coverage and will leave gaps. Prioritization is 80/20. The MBE subjects that the skill says historically appear most (Civ Pro, Evidence, Con Law, Contracts) get the largest share, and narrower subjects get minimum viable coverage. The skill notes that past frequency is not a prediction.